To help her warehouse-audit agent pace itself, a developer planned to write a line into the system prompt telling Claude Haiku 4.5 how much room it has. On that model the line is unnecessary. Claude Haiku 4.5 and Claude Sonnet 4.5 are the only models with context awareness, meaning they track their remaining context window during a conversation. The Claude API places the total window size in the system prompt of every request:

```xml
<budget:token_budget>200000</budget:token_budget>
```

The figure equals the context window available to the request, which is 200k tokens on both models. She enables nothing and never sends this tag herself. Other models do not receive it; for an explicit budget, she would use task budgets (beta) on a model that supports them. Claude Sonnet 4.5 is retired on Anthropic-operated platforms, while partner-operated platforms set their own retirement schedules.